Message type 7 is sent only after the media handshake has finished, and it goes over the signaling socket. Its name is Client Ready. Two earlier signaling messages precede it: msg_type 1, the client's Handshake Request, and msg_type 2, the server's Handshake Response carrying `media_server.server_urls`. Together these make up the opening flow of the signaling (control plane) WebSocket in Zoom RTMS, per the partner-built Zoom plugin for Claude in anthropics/knowledge-work-plugins.